**Glossary for the Claude API browser toolset**

These terms describe the browser use tool, `browser_toolset_20260801`, through which Claude drives a browser that your application runs.

**Member tool.** One action within the toolset. Examples include `navigate`, `read_page`, `left_click`, `type` and `screenshot`.

**Call.** A `tool_use` block from Claude. Its `name` is the member tool, its `input` contains that member's parameters and nothing more, and it is marked as belonging to the browser toolset. The identifying fields of a screenshot call look like this:

```json
{"name": "screenshot", "toolset_name": "browser"}
```

**`toolset_name`.** A field that travels in both directions. Claude sets it to `"browser"` on every call, and your application must repeat `"toolset_name": "browser"` on every `tool_result` it sends back.

**Executor.** The code on your side that performs the action a call requests.

**Default-off members.** The four members that Claude cannot use until you opt in: `javascript_exec`, `file_upload`, `read_console` and `read_network`.

**`configs`.** The map on the toolset's `tools` entry that enables a default-off member. Use it only when the executor implements the member and the task requires it. `javascript_exec` carries a further limit: it runs with the page's full privileges and so belongs only in sessions without credentials. Enabling console reading looks like this:

```json
{"type": "browser_toolset_20260801", "configs": {"read_console": {"enabled": true}}}
```

**Browser toolset class.** A class in the Python and TypeScript SDKs, and the place to begin in those two languages. The SDK's tool runner can drive it, which replaces handling each call yourself. The class is in beta, while the tool itself requires no beta header.